# Cheat sheet: the connection check for a Helm-installed MCP tunnel (Claude Enterprise)

**Commands**

```bash
kubectl -n mcp-tunnel get pods -l app.kubernetes.io/component=gateway
kubectl -n mcp-tunnel logs -l app.kubernetes.io/component=gateway -c tunnel-client --prefix --tail=-1 |
  grep -E "relay authenticated|at capacity"
```

The second command is the template for all Helm log reading on a tunnel. The selector, `--prefix` and `--tail=-1` stay fixed, and `-c` takes `tunnel-client` or `mcp-proxy`. The name `mcp-tunnel` and the file `values.yaml` are assumed unless a step says otherwise; swap in your own install name everywhere if it differs, including on linked pages.

**Time filters**

| Task | Container | `kubectl logs` | `docker compose logs` |
|---|---|---|---|
| Connection check | `tunnel-client` | none | none |
| Tool-call test, run within 2 minutes of the call | `mcp-proxy` | `--since=2m` | `--since 2m` |
| Tracing a failure | both | `--since=15m` | `--since 15m` |

**A pass needs all three signs**

1. Every gateway pod reads `2/2` in the `READY` column.
2. Your route names appear in the `relay authenticated` lines.
3. The output has no `at capacity` line.

**Anything else**

- If `relay authenticated` is still absent on a repeated search, follow "The tunnel client never connects".
- If a pod stays under `2/2`, follow "A rollout doesn't finish".
- If a route name isn't listed, add the route.
- If `at capacity` appears, follow "The tunnel is at capacity". The exception is an older line from a Helm pod that shows `2/2`.

A Docker Compose install checks the two log signs from its deployment directory with `docker compose logs tunnel-client | grep -E "relay authenticated|at capacity"`. Research preview tunnels can use these checks only on release 3.0.0 or later.